**What goes in the `thinking` field when dropping a manual budget?**

*Moving my Claude API calls off extended thinking. What exactly do I send, and can I leave the field out?*

Set `thinking` to `{type: "adaptive"}` and include no `budget_tokens`. That replaces the budget you used to set by hand with adaptive thinking, where Claude determines how much reasoning a request needs. In Python:

```python
thinking={"type": "adaptive"}
```

The C# and Go SDKs name the field `Thinking`. Omitting it is an option on models where thinking is always on or on by default. Claude 5 and later models and Claude Mythos Preview think when the field is absent. On other models, including Claude Opus 4.6 and Claude Sonnet 4.6, leaving it out means thinking is off, so set it explicitly.